**`display: "updates"` for Claude Opus 5.6 (beta)**

The `"updates"` display setting fills progress-update `thinking` blocks, the otherwise empty blocks in which Claude Opus 5.6 delivers updates longer than a sentence or two. Send it with the `thinking-display-updates-2026-08-18` beta:

```text
thinking: {"type": "adaptive", "display": "updates"}
```

Each progress-update block then contains a summary of its update, and the model's reasoning remains hidden. In the interface, show users the `text` blocks plus each `thinking` block that has text.